The logs of a fantasy-football app show several login attempts ending in `access_denied`. The developer's own Claude account signs in fine, but friends who got the link say that they saw a notice and were turned away.

The app's Sign in with Claude OAuth app is still in testing, the state in which every new app starts. Anyone who isn't on its **Test users** list sees a message that the app is in testing. If that person returns to your app, the app receives `access_denied`. The developer gets through because an app's creator is already a test user.

There are two ways forward in the Claude Console. Add each friend's Claude account email address under **Test users** on the **Settings** tab, up to 10 people, or publish the app for review so that any Claude user can sign in. The feature is in beta.